A new tool might be expected simply to cut the Time, Effort and Resources that creative work requires. Claude Academy's AI Fluency for Creative Work course teaches that plain reduction is rare and that these production constraints get rearranged rather than simply removed. This idea is a key takeaway of the Production Lens lesson, where it falls under Technological Complexity, the course's term for how technology acts on production constraints.